**Q: I assume Anthropic's Product Engineering team only turned to Claude Code as a last resort, after asking the team that owned the code. Correct?**

No, it was the reverse. In Anthropic's July 24, 2025 article "How Anthropic teams use Claude Code", the Product Engineering team called Claude Code their "first stop" for any programming task. They asked it which files to examine for bug fixes, features or analysis, which removed the manual work of gathering context before building. For bugs in unfamiliar codebases, they asked: "Can you fix this bug? This is the behavior I'm seeing". They then reviewed the proposed solution without needing to rely on other engineering teams for help.